Public scores for a newly released AI model reveal little about how it handles one scientist's particular work, and new releases arrive often. A repeatable test made from your own tasks answers the question within minutes. Learners build such a five-task benchmark in AI Fluency for Scientists, a beta course on Claude Academy.